Statuses record the outcome for each change measured alone in a measured latency search on a Claude API workload. There are three: "kept" for a change that did its job, "can't tell" for one whose quality or seconds fall within the noise, and "dropped" for one that clearly failed or made its target measurably worse. Every change in this stage receives one of them, and a one-line reason is written beside it.